**Q: So the target in a math-proof siege run gets fixed at the start and can't change, correct?**

Not quite. In the siege skill of the math-proof Claude Code plugin, the judge keeps a ledger of claims, and one of them is the goal, set in round 1. The judge may set a new goal in a later round. In particular, once the goal is proved, the judge may raise it to a more significant statement.

The earlier result is kept when that happens. The proved goal stays in the ledger as the fallback result, and the judge returns to it if two waves (rounds of questions sent to workers) bring the raised goal no nearer.